**Q: Monorepo question! We keep skills in `.claude/skills` inside individual package folders, and I start Claude Code from the repo root. After I turned on the Bash sandbox, those package skills don't load. What's going on?**

Claude Code 2.1.319 (November 6, 2026) changed nested skill loading. With the Bash sandbox on, skills in `.claude/skills` folders below the starting folder load only if you start Claude Code there or `/cd` there.

That gives you two ways to get a package's skills. You can start Claude Code in the package folder instead of the repo root, or you can use `/cd` during the session to move to that folder. The change was tied to the Bash sandbox being on, which matches when you noticed the difference.